The loud gate in the ip-legal takedown skill (anthropics/claude-for-legal), a warning shown before a DMCA takedown notice is delivered, explains the risk under 17 U.S.C. §512(f). It states that §512(f) creates liability for knowing material misrepresentations. It also names the fact pattern it says the provision was written for: sending a takedown on material that is in fact licensed, owned by someone else, or fair use.